A Python service that writes listings for a real-estate site needs Claude through the company's AWS account. The developer would like a client library so she doesn't assemble and sign JSON requests herself.

Anthropic's Python SDK includes `AnthropicBedrock`, a client for Amazon Bedrock. It takes AWS credentials and a region, and exposes `messages.create`. This example calls Claude Opus 4.6 by its inference profile ID:

```python
from anthropic import AnthropicBedrock

client = AnthropicBedrock(
    aws_access_key="<access key>",
    aws_secret_key="<secret key>",
    aws_session_token="<session_token>",
    aws_region="us-west-2",
)

message = client.messages.create(
    model="global.anthropic.claude-opus-4-6-v1",
    max_tokens=256,
    messages=[{"role": "user", "content": "Hello, world"}],
)
print(message.content)
```

Models numbered 4.6 or lower don't support API version `2026-10-21` on Bedrock, which the latest SDK sends by default. She installs the earlier major version with `pip install -U "anthropic[bedrock]<2"`.